**Defining a read-only analysis subagent in TypeScript (Claude Agent SDK)**

An application that wants a delegated agent to inspect code, with no Edit, Write, or Bash access, describes that subagent as a plain object. The object carries a `description`, a `prompt`, and a `tools` array of Read, Grep, and Glob. It is keyed by name under `agents`, which sits beside `allowedTools` in the `options` handed to `query()`. The import path is `@anthropic-ai/claude-agent-sdk`.

```typescript
import { query } from "@anthropic-ai/claude-agent-sdk";

const agents = {
  "code-analyzer": {
    description: "Static code analysis and architecture review",
    prompt: "You are a code architecture analyst.",
    tools: ["Read", "Grep", "Glob"]
  }
};

for await (const message of query({
  prompt: "Analyze the architecture of this codebase",
  options: { allowedTools: ["Read", "Grep", "Glob", "Agent"], agents }
})) {
  if ("result" in message) console.log(message.result);
}
```